Choosing a design pattern for AI agents, such as an orchestrator-worker model, and knowing when each approach fits is a question that Anthropic and Asana address in a joint webinar on claude.com. The webinar groups this material under the heading "Agent architecture in practice." Available on demand, the session is called "How Anthropic and Asana transform work at scale with AI agents."